Going past 4,000 requests per minute or 500,000 queued batch requests on Claude's Message Batches API means going beyond the Scale tier. To arrange that, contact sales through the Claude Console's Rate limits page at `platform.claude.com/spending/rate-limits`. On Claude Platform on AWS and Claude Models on Google Cloud (Anthropic managed), use **Request higher limits** there if it's shown. Limits above Scale fall under the Custom tier.